# Troubleshooting Checklist: A TypeScript MCP Client That Differs from the Tutorial

When a TypeScript chatbot client for Model Context Protocol (MCP) servers does not build or behave like the one in the "Build an MCP client" tutorial (2026-07-28 docs), compare these four areas.

**Are the versions high enough?** Node.js must be 24 or higher, `npm` should be the latest release, and the TypeScript MCP SDK must be 2.0.0 or higher. The operating system can be macOS, Windows or Linux.

**Was `package.json` edited after `npm init -y`?** It has to set `"type": "module"` and contain this entry under `"scripts"`:

```json
"build": "tsc && node -e \"require('fs').chmodSync('build/index.js', '755')\""
```

The first half compiles the TypeScript. The second half sets mode `755` on `build/index.js` so that the file is executable.

**Does `tsconfig.json` match?** It belongs in the project root. The build script expects output in `build`, which comes from `"outDir": "./build"` with `"rootDir": "./"`. The other values are `"target": "ES2022"`, `"Node16"` for both `"module"` and `"moduleResolution"`, and `"types": ["node"]`. Four flags are true: `strict`, `esModuleInterop`, `skipLibCheck` and `forceConsistentCasingInFileNames`. The file includes `index.ts` and excludes `node_modules`.

**Is version negotiation still on the default?** A client that never probes `server/discover` may have been constructed without the option that turns probing on. The SDK's default mode is `'legacy'`, and `"auto"` must be passed explicitly:

```typescript
new Client(
  { name: "mcp-client-typescript", version: "1.0.0" },
  { versionNegotiation: { mode: "auto" } },
);
```

In `"auto"` mode the `Client` probes `server/discover` and uses the `2025-11-25` handshake as its fallback.